**`claude plugin validate` and the developer portal's Validate button**

`claude plugin validate` is the Claude Code command to run first before submitting a plugin to Anthropic's directory. Give it the path to the plugin folder, from the folder's parent:

```bash
claude plugin validate ./expense-reports
```

It prints `✔ Validation passed` when the manifest and any component files parse, and names the field to fix when they don't. The second step is selecting **Validate** in the developer portal at https://claude.ai/directory/manage. The portal is where every validation check runs.